**The helper module of the scvi-tools skill**

Anthropic's bio-research plugin, kept in the GitHub repository anthropics/knowledge-work-plugins, contains a skill for deep learning analysis of single-cell data with scvi-tools. Alongside its command-line scripts, the skill ships `scripts/model_utils.py`, a module of Python functions meant to be imported into custom workflows. It offers seven functions, and they fall into three groups according to the stage of analysis they serve.

The first group works on the data and the model. `prepare_adata()` prepares data, which covers quality control (QC), the selection of highly variable genes (HVGs) and layer setup. `auto_select_model()` suggests the best model. `train_scvi()` trains a model, and despite its name it handles two: scVI, which the skill lists for unsupervised integration of scRNA-seq data, and scANVI, which it lists for scRNA-seq data with labels.

Three functions of the second group examine the data and the outcome. `evaluate_integration()` computes integration metrics. `quick_clustering()` combines three steps in one function, namely neighbors, UMAP and Leiden. `get_marker_genes()` extracts differential expression (DE) markers.

The last group has a single member, `save_results()`, which saves the model, the data and the plots.

For material on scvi-tools itself, the skill names four key resources. The documentation is at docs.scvi-tools.org, and the tutorials are on the same site. The Model Hub is hosted on Hugging Face at huggingface.co/scvi-tools, and the GitHub issues are those of the scverse/scvi-tools repository.